**Closing a dialog or exiting Claude Code with a double press**

Whether a second keypress will only close the current dialog or quit Claude Code altogether is spelled out in the hint shown after the first press. For most dialogs the double press closes the dialog instead of exiting. No entry in `~/.claude/keybindings.json` can reassign the keys involved, because both are reserved. They are `Ctrl+C` and `Ctrl+D`.